A season-long fixture schedule for an amateur football league finished after eight minutes and never reached Claude. In the same pass, a quick referee lookup raised a `KeyError`, and the program died with the schedule in memory.

In a loop for async tools on the Messages API, late results (final results of calls earlier answered with `status: "running"`) are collected before the new calls are answered. An exception that leaves the loop loses both those results and Claude's response. Anthropic's Python loop catches it for each non-`wait` call, where `first_result` runs or starts the tool:

```python
for call in calls:
    if call.name != "wait":
        try:
            first_results.append(first_result(call.name, call.id, call.input))
        except Exception as error:
            first_results.append({"type": "tool_result", "tool_use_id": call.id,
                                  "content": f"{type(error).__name__}: {error}", "status": "failed"})
```

The failed result carries the error type and message. A tool name that the application doesn't recognize is handled alike, with a failed result such as `f"Unknown tool: {name}"`.